A candle maker sells through Shopify, collects some payments through Stripe and is moving her books from QuickBooks to Xero. She fears her revenue will show up twice.

Anthropic's Small Business plugin has two rules against double counting in its connector map. With two ledgers connected, skills read both, one is named as the source of record for totals, and the two are never summed. With a storefront (Shopify or Square) and a payments connector (PayPal, Square or Stripe) both connected, an order and its settlement are one sale. Revenue comes from whichever the owner names as source of record, and the other supplies timing, fees or stock. If the candle maker names Shopify, revenue comes from Shopify and Stripe fills the supporting role. Of her two ledgers, only the named one provides totals.